A switch statement that decides how your app treats a Claude API user profile needs three known branches and a default. A profile with no enforcement action open has the value `unrestricted`, one with an open ban has `banned`, and one with any other open action has `restricted`. The default branch should do whatever the `restricted` branch does, because that is how unrecognized values are meant to be treated. The field that this statement reads is the profile's `enforcement_status`.